**Troubleshooting: a message thread continue request raises an error (Python SDK)**

*Symptom.* You send the Claude Messages API `thread` field yourself (message threads, beta `message-threads-2026-08-12`), and a request with `thread={"type": "continue", ...}` raises `anthropic.APIStatusError`.

*Find the code.* The thread-specific reason sits in the error body at `error.details.error_code`. The body may not be a dict, and the nested keys may be missing, so guard each step:

```python
def error_code(e: anthropic.APIStatusError) -> object:
    body = e.body if isinstance(e.body, dict) else {}
    return ((body.get("error") or {}).get("details") or {}).get("error_code")
```

*Act on the code.*

| Code | Action |
|---|---|
| `thread_not_found` | Replay, unless the last reply itself came from a replay |
| `thread_not_found` right after a replay | Stop threading this conversation |
| `thread_already_continued` | Replay |
| `thread_continue_in_flight` | Replay |
| `thread_unsupported_request` | Stop threading this conversation |
| Anything else | Re-raise |

To replay is to send your saved history plus the new messages in a fresh request with `thread={"type": "create"}`. To stop threading is to send the failed turn, and all turns after it, without the `thread` field.

*Why a second `thread_not_found` is treated differently.* If a thread that you just rebuilt can't be continued either, replaying again would have you creating a new thread on every turn. Keep a boolean such as `replayed` that says whether the last reply came from a replay, and check it when `thread_not_found` arrives.

*Check the create request too.* A create request can also fail with `thread_unsupported_request`. The response is the same: give up the thread for that conversation. Other errors on a create request should be raised to the caller.